**What Claude Code is**

Claude Code is Anthropic's terminal-based coding assistant. It runs directly in the command line, so a developer has Claude available in the terminal for whatever coding task or project is under way.

Its abilities fall into four groups, each serving part of the development workflow:

1. **File operations**, for working with the project's files.
2. **Terminal access**, for running commands.
3. **Web access**, for finding information online.
4. **MCP server support**, for adding more tools.

The file tools are the ones that touch the codebase itself. With them Claude Code can search the files in a project, read them and edit them. A developer who asks it to rename a function is relying on all three actions: searching finds the files that mention the function, reading shows how it is used, and editing makes the change.

MCP server support differs in kind from the other three groups. File, terminal and web tools come with Claude Code, whereas MCP (Model Context Protocol, an open standard) is the way to extend that set. An MCP server supplies tools, and connecting one makes those tools available to Claude Code. The added tools can be specialized for a database, an API or any other service that the developer works with. Two developers can therefore start from the same built-in tools and end up with different toolsets, depending on which servers each has connected.